**Which Agent SDK features need rebuilding after a migration?**

Limiting turns, running logic around tool calls, planning before acting, styling output and handling slash commands were all automatic for developers using the Claude Agent SDK. In SDK terms these are `max_turns` (TypeScript: `maxTurns`), `PreToolUse`/`PostToolUse` hooks, plan mode, output styles and slash commands. Once Anthropic takes over the agent loop, responsibility for each passes to the application that sends and receives session events. This is the tradeoff of moving to Claude Managed Agents, Anthropic's beta managed infrastructure for agents.